**Glossary: five similar names for Claude on AWS**

Several AWS-related names for Claude look alike but refer to different things. Each entry below says what the name covers and how it differs from its neighbors.

**Claude in Amazon Bedrock.** The offering that serves Claude through the Messages API on Amazon Bedrock. Requests go to the path `/anthropic/v1/messages` and have the shape that developers know from the Claude API. Authentication, billing and security boundaries are AWS-native.

**`bedrock-mantle`.** The Amazon Bedrock endpoint behind Claude in Amazon Bedrock. AWS manages its infrastructure, and it has *zero operator access*: Anthropic personnel cannot access the inference infrastructure. A sensitive application built on it can stay entirely inside the AWS security boundary.

**`bedrock-runtime`.** The other Amazon Bedrock endpoint for Claude. It carries the `InvokeModel` and `Converse` APIs, and Anthropic documents it under the name Claude *on* Amazon Bedrock. The preposition matters: "in" points to the Messages API on `bedrock-mantle`, and "on" points to `InvokeModel` and `Converse` on `bedrock-runtime`.

**Claude Platform on AWS.** An alternative on AWS that Anthropic operates, billed through AWS Marketplace. The operator sets it apart from Claude in Amazon Bedrock, whose infrastructure is AWS-managed.

**Claude Managed Agents for Amazon Bedrock.** The product for running agents on Amazon Bedrock.

| A developer says | The matching name |
| --- | --- |
| "I want the Messages API on Bedrock." | Claude in Amazon Bedrock (`bedrock-mantle`) |
| "My code calls `Converse`." | Claude on Amazon Bedrock (`bedrock-runtime`) |
| "I want Anthropic to operate it, with AWS Marketplace billing." | Claude Platform on AWS |
| "I want to run agents on Bedrock." | Claude Managed Agents for Amazon Bedrock |